**Two timelines: the webhook delivery and the session run**

A Claude Managed Agents environment created with `config: {type: "self_hosted"}` runs tool calls on your own infrastructure, through a worker that claims items from Anthropic's work queue. That worker can poll all the time, or a webhook can wake it. In the webhook design you register for the `session.status_run_started` event, verify each delivery, drain the queue with the SDK's work poller, and give every claimed item to `handle_item()`.

The design has two timelines of different lengths. A webhook delivery is an HTTP request with a timeout, and a session run lasts longer than that timeout. A handler that awaits the drain holds the delivery open for work that outlasts it. The handler therefore acknowledges the delivery and lets the drain continue as a background task, and the process stays alive until the drain finishes.

In the Python SDK, where `client` is an `anthropic.AsyncAnthropic` instance and `drain()` is your coroutine that empties the queue, the short timeline looks like this:

```python
async def handle(raw: bytes, headers: dict[str, str]) -> dict:
    event = client.beta.webhooks.unwrap(raw.decode(), headers=headers)
    if event.data.type != "session.status_run_started":
        return {"status": "ignored"}
    asyncio.create_task(drain())
    return {"status": "accepted"}
```

Verification comes first, through `unwrap()`. Any other event type gets `{"status": "ignored"}`, and the matching event schedules the drain and gets `{"status": "accepted"}`.

Each language detaches the long timeline in its own way:

| Language | Background mechanism |
|---|---|
| Python | `asyncio.create_task` |
| TypeScript | a detached promise |
| Go | a goroutine off `context.Background()` |

Python has one extra caution. If your web framework may garbage-collect the task that `asyncio.create_task(drain())` returns, keep a reference to it.